An insurance claims summarizer submits its work to Claude in message batches, and the Ruby report that counts them has shown the same total for weeks. The developer reads only what the first list call returned.

List methods in the Claude API are paginated, so one response holds one page of results. The Anthropic Ruby SDK offers two ways to go further. `auto_paging_each` is an iterator that fetches more pages as needed, with no manual page requests. The pair `#next_page?` and `#next_page` gives more granular control, one page at a time.

A complete count needs no per-page logic, so the iterator is the better match:

```ruby
anthropic = Anthropic::Client.new
page = anthropic.messages.batches.list(limit: 20)

count = 0
page.auto_paging_each { |batch| count += 1 }
puts(count)
```

If the report later needs to act between pages, `page.next_page?` says whether another page exists and `page.next_page` retrieves it.